Models earlier than Claude 4 take the older of Anthropic's two text editor definitions on the Claude API, `text_editor_20250124`. An application that switches its requests from such a model to Claude 4 or a later one should change the tool's `type` as well, to `text_editor_20250728`. Because the target model settles the choice, these versions are described as model-keyed. With either one, the editing itself is executed by your application.